# `@` or `/`: questions about reaching MCP content in Claude Code

**An MCP server is connected. What does each character reach?**
The `@` character reaches resources, which are content that the server exposes and that you mention as you would a file. The `/` character reaches skills that the server provides, on Claude Code v2.1.331 or later (v2.1.347 or later for claude.ai connectors).

**How do the two names differ for the same server?**
Take a server you added called `docs`. A resource mention follows `@server:protocol://resource/path`, while a skill's name follows `<server>:<skill>`:

```text
Please review the API documentation at @docs:file://api/authentication
```

```text
/docs:pdf report.pdf
```

The first prompt points at a resource. The second runs the `docs:pdf` skill on `report.pdf`.

**Do I need to remember resource paths?**
No. After you type `@`, resources from all connected servers show up with your files in the autocomplete menu, which supports fuzzy search on resource paths.

**What happens to a resource that I mention?**
Claude Code fetches it and attaches it to the prompt automatically. It might be text, JSON, structured data, or any other content that the server provides.

**Can a prompt mention more than one?**
Yes. `Compare @postgres:schema://users with @docs:file://database/user-model` draws on two servers at once.

**My script uses `claude -p` and `@github:issue://123` wasn't attached. Why?**
With `claude -p`, a resource mention remains plain text.

**Is an @ mention the only route to a resource?**
No. For servers that support resources, Claude Code automatically supplies tools to list and read them.